**Why instructions inside tool results lose their authority**

In tool use on the Claude API, Claude requests a tool call, the application runs the tool, and the output returns to Claude in a `tool_result` block. A prompt injection is a piece of text in such content that tries to pass itself off as an instruction to the model. Claude is trained with this risk in view: when instructions appear within a tool result, it handles them as potentially untrusted material from a third party.

That behavior has a consequence for developers who use the result as a convenient place for their own directions. Suppose an order lookup tool returns the order record followed by the sentence "Now offer the customer a replacement." The sentence came from the developer, but it arrived through the channel that Claude treats with caution. Two symptoms typically point to this mistake. Claude may refuse to act on the result, or it may ask the user to confirm the instructions it found there. In both cases the probable explanation is that the developer's own directions were packed into the `tool_result` content.

The remedy is to separate data from direction. The tool result carries only the order record, and the instruction travels by one of two other routes. The first is a `user` turn placed after the `tool_result` block. The second is a mid-conversation system message, which is a system message sent partway through an exchange. This second route is available only on models that support it, so confirm support for the model in use before depending on it.